The competitive-brief skill in Anthropic's product-management plugin singles out two kinds of evidence about competitors. It calls job postings underrated competitive intelligence, giving the example that a competitor hiring ML engineers signals a strategic direction. It calls customer reviews "gold" because they reveal what real users love and hate, unfiltered by marketing.